**Q: I'm new to this. I saw the phrase "primed reasoning" in connection with Netomi and I can't work out why a website product would do its thinking ahead of time. What's the idea?**

Primed reasoning is the third of three technologies behind Netomi's Agentic Digital Experience (ADX), which adapts a website to each visitor. It works through much of a brand's complexity in advance and keeps the conclusions in Netomi's digital world model, a structured graph of the brand's products, content, policies, and actions. Founder and CEO Puneet Mehta gave the rationale as a question: "Much of what a model needs to understand about a brand stays the same from one customer to the next, so why reason through it billions of times?"